Fixing a caption, retitling a dashboard, or adjusting a chart doesn't require a message to Claude: clicking the item lets a person edit it by hand, and version history records such edits too. The alternative is a chat request, for instance "Change this to a weekly view" or "Add a filter for region." Both methods refine work in Claude Data, though view-only access doesn't permit editing a dashboard.